**Isn't the Files API on by default on a self-hosted Managed Agents server?**

*Fresh install of self-hosted Claude Managed Agents. I assumed file uploads came enabled and generally available, so I configured nothing for them.*

Both assumptions need correcting. On a self-hosted Claude Managed Agents server, the Files API is in preview, and it remains off until you give the server a file store, which is the place where file contents are kept.

A file store takes one of two forms. It can be a bucket, such as one on Amazon S3, Google Cloud Storage, or Azure Blob Storage. For servers on one host, it can instead be a directory. Since you haven't configured either, the Files API is off on your install.